**Why reading user profiles fails on Google Vertex in TypeScript**

An `AnthropicError` that appears when TypeScript code touches `userProfiles` or `beta.userProfiles` on a Google Vertex client is intended behavior. The user profile endpoints aren't served by that client, so both the regular and the beta property throw when they are read.

```ts
// vertexClient: AnthropicVertex
const profiles = vertexClient.beta.userProfiles; // AnthropicError
```

This check was added to `AnthropicVertex` on 2026-10-20, in version 0.22.0 of the Anthropic TypeScript Vertex SDK.